**Does Claude receive the email address of a personal Microsoft account?**

Yes. Once a person signs in to Claude's Microsoft 365 connector with a personal Microsoft account, such as a Hotmail or Outlook.com account, the address of that account is passed to Claude. It arrives because the sign-in requests two items beyond the Microsoft Graph permission list for personal accounts: `openid` and `email`. The personal account option appears on Free, Pro, Max, and Ultra plans and not on Team or Enterprise plans.